A ski resort's Ruby back office lists Claude models through a small helper that passes a beta name. After the move to v2 of the Ruby SDK, which uses Claude API version `2026-10-21`, the developer checks for exceptions, finds none, and nearly ships.

Silence proves nothing in this case. `client.models.list` and `client.models.retrieve` no longer take `betas:`. Passing it anyway does not raise, and the `anthropic-beta` header is simply no longer set. Searching the code for `betas:` near `client.models` finds these calls.

Beta headers now go through the same methods on the beta namespace:

```ruby
# Before
page = client.models.list(betas: [beta])

# After
page = client.beta.models.list(betas: [beta])
```

The return type changes as well. The beta methods give `Anthropic::Beta::BetaModelInfo`, while the non-beta ones give `Anthropic::ModelInfo`, so any helper code that checks for the latter class needs an update.